**Making Claude for Desktop launch a Rust MCP binary**

Claude for Desktop needs two pieces of information to use a Rust Model Context Protocol (MCP) server that has been compiled on macOS or Linux: what the server is called and which executable starts it. Both go into `claude_desktop_config.json`. The name, "weather" for the MCP tutorial's weather server, becomes a key inside `mcpServers`, and the binary's absolute path becomes the value of `command`:

```json
{"mcpServers": {"weather": {"command": "/ABSOLUTE/PATH/TO/PARENT/FOLDER/weather/target/release/weather"}}}
```